Kikoff, a fintech startup, first ran Claude Tag so that Claude contributed to Slack conversations only when someone mentioned it. Its biggest wins, Anthropic's November 13, 2026 guide for startups reports, arrived after the team allowed Claude to jump in on its own. In one incident Kikoff's sign-up broke. Claude traced the failure to a backend change, sized the impact, named the team that owned the fix, and opened a draft pull request so that the app would fail softly in the meantime.